**Q: I was told effort never works on Claude models limited to extended thinking. Is that an absolute rule?**

There is one exception. Claude Opus 4.5 is the only extended-thinking-only model that supports the effort parameter, the control for how many tokens Claude spends on a response. On that model, effort works alongside `budget_tokens`, the thinking token budget. Be careful about building new work on it, though, because Claude Opus 4.5 is deprecated on Anthropic-operated platforms. Anthropic's model deprecations page gives the retirement date and the recommended replacement. If you reach the model through a partner-operated platform, that partner sets its own retirement schedule, so check with the platform you actually use.